**Which hits more of the cache: flipping a web tool, or screenshots coming and going?**

*Designing an agent on the Claude API that might use both kinds of tool, and I want to compare their reach.*

Flipping a web tool reaches further. The prompt cache is a prefix in the order `tools` → `system` → `messages`, and a change at one level invalidates that level plus everything after it. Turning web search or web fetch on or off invalidates two levels, system and messages. Screenshot presence in computer use or browser use affects the messages cache, the final level, which is invalidated when images toggle between present and absent. For scale, modifying tool definitions is the widest change and invalidates all three levels.